A technical writer at a software company is asked to document warehouse tables, and the main reader will be an AI agent rather than a colleague. He is unsure what to include.

Anthropic's data team writes its analytics reference docs for retrieval by an LLM, according to "How Anthropic enables self-service data analytics with Claude" (June 3, 2026). The docs describe tables, covering grain (what one row represents), scope and exclusions. They explain the mechanics of gotchas, for example "exclude known free-email domains, but keep custom ones like anthropic.com." They also carry explicit routing triggers, such as "IF the question is about experiment lift… DO NOT use for raw event counts." The team leaves out prescriptive recipes that go stale.